**Five wrong assumptions about a flagged agent**

Administrators who handle risk detection flags in Claude Managed Agents can be caught out by the beliefs below. Each one is followed by the actual behavior.

1. *"A pause just freezes things where they are."* Pausing an agent stops all of its running sessions, prevents new ones from starting, and ends the sandboxes of all its sessions. Resuming the agent leaves those sandboxes gone.

2. *"A session that the pause stopped is finished."* After the agent is resumed, a stopped session carries on when its next message arrives. The sandbox that the pause ended isn't restored by resuming.

3. *"Once I resume, the agent stays up."* That is not assured. When the automatic pause feature of risk detection is on, the next check can pause the agent once more.

4. *"Turning off a tool on the agent removes it everywhere."* Sessions that already exist keep the tools that they started with. Those sessions need attention of their own, and so do any coordinators and clients that pin the agent's old version.

5. *"I can dismiss the flag now and restore it if I was wrong."* Dismissal is meant for a flag that is a mistake, and it is final. The command is **Dismiss session**, in the menu (⋯) on the session's row, and nothing reverses it.